**We pick tools per request but always send the same output schema. Do we still get the cached grammar?** *Our agent on Claude Sonnet 5 shows different tools depending on the user's task.*

An unchanged schema isn't enough in that setup. On Claude Sonnet 5, Claude Mythos Preview and the other models numbered 5.5 or lower, the Claude API compiles schemas into a grammar and caches the result. When one request uses both structured outputs and tool use, changing its set of tools invalidates that grammar cache, just as altering the schema's structure does.

Compilation adds latency, so a request whose tool set has changed can be slower than one that reuses the same schema and tools. Rewording only `description` fields has no effect on the cache.